**What are `policy_violation_investigation` and `csae_report` in Access Transparency?**

*Came across both strings while writing a parser for `cmek_preserve` events.*

They are preservation reason codes for `cmek_preserve` events, the Access Transparency events that record CMEK content preservation. Anthropic added both codes to the Access Transparency documentation on July 10, 2026, when it expanded the coverage of `cmek_preserve` events. The same update added a filter example and an example event payload, which are useful references for a parser. It also clarified when the event appears: a preservation event is written whether a human reviewer or an automated safety pipeline initiated the preservation. Your parser should therefore not assume, just because a `cmek_preserve` event exists, that a person started it.